**Chat only** is a choice for the **Claude Desktop home** setting on the Config pages of Claude for Government. It was added in release 2026.10.21.1. Members covered by this choice get Chat without Advanced file analysis and without Cowork. With **Chat only** selected, the new home screen shows on Claude Desktop 2.2553.0 or later.